**Q: I ran the Binder Gauntlet fetch script and there's no `.a3m` file in `target/`. The download must have failed, yes?**

No, that file is never downloaded. `target/Q9NZQ7.a3m` is a multiple-sequence alignment for the PD-L1 construct, and in the Binder Gauntlet sample from Anthropic's life-sciences repository you build it yourself; `fetch-sample.sh` creates everything except the alignment. You need it only if one of your predictors uses an alignment for the target side, where it serves as the target-side input. In that case, build it before the session with that predictor's own alignment tooling. The sample README notes that "this is the one step that may need the network."